**I'm building a research agent on Claude Managed Agents that should read three specific sites. Which settings do I touch?**

Two places. First, list the sites in the environment's `allowed_hosts`; under `limited` networking, that list also governs `web_search` and `web_fetch`:

```json
{
  "networking": {
    "type": "limited",
    "allowed_hosts": ["a.example.com", "b.example.com", "c.example.com"]
  }
}
```

Second, list the same sites in the tool's `allowed_domains`, or set `blocked_domains` to shut some out. Those two domain lists, along with `enabled`, go on the tool's `configs` entry in the agent toolset, not on the environment. Hosts added to `allowed_hosts` for these tools are also open to the sandbox container. For jobs that don't need the web, set `enabled: false` on both tools.